**Default provenance rule for local MCP servers**

The fallback rule for installing a Model Context Protocol (MCP) server on your own machine applies whenever you are unsure about where it comes from. It has three parts. Install only servers whose source code you can read. Install only servers whose publisher you can identify. Pin the exact version instead of tracking `latest`. Following the rule reduces the odds of a bad trust decision, although no provenance check can prove in advance what a server will do once it runs.